A regional sales manager needs one number broken down a new way, files a request with the reporting team, and is told a new dashboard will have to be built. L'Oréal had this problem at global scale. According to Anthropic's enterprise AI transformation guide for retail, L'Oréal's traditional approach required building custom dashboards for each ad-hoc question, which created bottlenecks that slowed decision-making. The guide describes L'Oréal as the world's largest cosmetics and beauty company, operating in over 150 countries with 37+ international brands across skincare, haircare, makeup and fragrance. Its answer was to deploy Claude to transform how 44,000 employees access and analyze business data, with employees asking their questions in natural language.